**A banned-word list that never stops growing**

Marta looks after the comment section of a regional cooking website. Her filter is a spreadsheet of banned words, and each change to the house rules means another evening of editing it.

Claude can do this sorting through the Claude API. The Claude Cookbook recipe "Building a moderation filter with Claude", written by Alex Albert and published on March 3, 2024, shows how to build a content moderation filter for user-generated text, meaning comments, posts and titles that visitors write. Its central idea is that the rules and the categories are written directly into the prompt.

That suits Marta because the rules stay easy to customize and to experiment with. She describes what belongs under "BLOCK" and what belongs under "ALLOW", sends each comment along with those descriptions, and rewords them when she wants to try a different rule. The recipe's Python code uses the model `claude-haiku-5-5`.